Token acceptance at the receiver comes first in an agent identity rollout on self-hosted Claude Managed Agents. Agent identity means that your server sends a short-lived signed token naming the agent with that agent's MCP calls, and the receiver is the MCP server or gateway that checks it. Configure the receiver to accept an agent's tokens, and only afterward have the agent start sending them. Reversing the two steps can make the agent's calls fail.